# Checklist: searching for latency options after the obvious ones are done

Use this when an application on the Claude API has had a first round of latency work and someone asks what is left.

**1. Confirm the request and display settings first.** This group covers caching, streaming and thinking display. Its aim is a shorter wait, or a shorter visible wait, with no change to what the model can do.

- User-facing requests are streamed, so a reader starts with the first output that appears and is not held until the last.
- The team understands that streaming and thinking display mostly alter how long the wait feels, and alter its real length much less.

**2. Scan for anything new.** Read two pages of the Claude Platform documentation: the features overview and the release notes. In the release notes, cover the entries dated since the release of the model that the code runs now.

**3. Keep a find only if it passes one of five tests.** A feature, model or setting is a latency candidate when it could bring:

- fewer calls;
- a shorter time to first token (TTFT), the delay before the first token of a response arrives;
- fewer output tokens;
- faster output;
- less time spent outside the model.

**4. Classify each candidate.** Read its own documentation page, then place it by what it changes: a request or display setting, a loop or output change, or a tradeoff that gives up dollars, capability or answers for seconds.

**5. Run the eval before adopting it.** No kind of lever is exempt.

**6. Record the scan.** Note which pages were read and the span of dates covered.